The Messages API isn't served by a self-hosted Claude Managed Agents server, and neither are other APIs outside Managed Agents. Requests for them return a `404` error. An application that needs both keeps its Managed Agents client pointed at your server and adds a second SDK client that calls the Claude API or your inference provider.